**Timeline trace: which events a reconnecting PHP client sees in Managed Agents**

Consider a Claude Managed Agents session whose PHP client lost its connection. The letters below stand for events, each of which has a unique `id`.

| Moment | What happens | In history? | On the new stream? |
|---|---|---|---|
| t0 | Event A occurs while the client is offline | yes | no |
| t1 | The client opens the stream, which starts buffering | | |
| t2 | Event B occurs before the history is listed | yes | yes |
| t3 | The client lists history | | |
| t4 | Event C occurs | no | yes |

Event A explains why history is needed: a stream delivers only events that occur after it opens. Event B explains the order and the duplicate check. Opening first, listing second and tailing third leaves no gap, at the cost of overlap. Had the client listed first and opened later, an event falling between those steps would be in neither place.

At t3 the history comes from the same iterator that serves for polling:

```php
$seenEventIds = [];
foreach ($client->beta->sessions->events->list($session->id)->pagingEachItem() as $event) {
    $seenEventIds[$event->id] = true;
}
```

The live loop over the already open `$stream` then drops B by its ID, records C, and prints any agent text:

```php
foreach ($stream as $event) {
    if (isset($seenEventIds[$event->id])) {
        continue;
    }
    $seenEventIds[$event->id] = true;
    match ($event->type) {
        'agent.message' => array_walk(
            $event->content,
            static fn($block) => $block->type === 'text' ? print($block->text) : null,
        ),
        default => null,
    };
    if ($event->type === 'session.status_idle' && $event->stopReason->type !== 'requires_action') {
        break;
    }
}
$stream->close();
```

The `agent.message` arm outputs only text blocks, and `default => null` passes over other event types. If A were an unanswered `ask`, it would still need an allow or deny reply.